The head of litigation at a retail chain mostly fields claims brought against her company, and she needs her tools to think about what those claims could cost and who might cover them. When she answers defense in the `/cold-start-interview` skill of the litigation-legal plugin (anthropics/claude-for-legal on GitHub), the calibration that follows uses defense framing.

Risk calibration then centers on exposure, reserves, settlement authority and insurance coverage. Reserves apply to in-house users only, so they appear for her but would not for a defense associate at a firm. Exposure is assessed and, where applicable, tendered to insurance. Demand letters are treated as received and triaged. Discovery is defensive, which the skill spells out as responding, asserting privilege and narrowing. This framing fits a respondent, someone who defends businesses or individuals against claims.